Structured outputs makes Claude reply in JSON that follows a schema sent with the request, and Claude Platform supports it on both Fable and Mythos models. The three Fable IDs are `claude-fable-5-2`, `claude-fable-5-1` and `claude-fable-5`. The four Mythos IDs are `claude-mythos-5-2`, `claude-mythos-5-1`, `claude-mythos-5` and `claude-mythos-preview`.